`allowedWorkspaceFolders`, the Claude Desktop key holding a list of permitted folders, changed in two ways in v6.6395.0 (2026-11-17). In local Code sessions, the Read tool could open a long tool result that its own session had saved, even outside the listed folders. Over SSH to Linux and Mac hosts, file work in the folders a session started with went on while the app was away, and a tighter list reached a running session only when the app was back.